**I'm fairly new to Anthropic's Admin API. An older snippet reads `roles` from a group and `name` from a role, and I see neither field. Did I call something wrong?**

Probably not. If your requests send `anthropic-version: 2026-10-21`, the snippet predates two changes to RBAC (role-based access control) objects in the Admin API.

Claude API version `2026-10-21` stopped returning `roles` on RBAC groups, and `role_ids` took its place. The same version stopped returning `name` on RBAC roles, and `display_name` is what you read now.

| Object | Removed field | Use instead |
|---|---|---|
| RBAC group | `roles` | `role_ids` |
| RBAC role | `name` | `display_name` |

Update both field references in the snippet before running it against this version.